A Claude Code artifact is a live web page built from a session's full context, and a single one can combine material of several origins. Anthropic's June 18, 2026 announcement illustrates this with an incident page. From the code, it takes a failing test and the function behind it. From a connected monitoring tool, it takes an error spike. From the session just run, it takes the root-cause reasoning.